Imagine a chat app that shows a "try another model" button after Claude refuses a request, and a user who clicks it seven minutes later. That retry pays the cache write price on the second model, even though the refusal came with a credit token. The token expired when more than 5 minutes had passed, and the cheaper cache read billing expired with it. This 5-minute window belongs to fallback credit, a beta feature of Claude Platform.